**Worked example: following a local Claude Code session from a phone**

Priya wants to start a refactor on her laptop and keep an eye on it from the Claude mobile app. She uses Remote Control, where the session runs on her local machine while she works with it from the app.

First she confirms that the laptop is signed in with her claude.ai account, since Remote Control doesn't support API keys. She then launches the session with a starting permission mode, the setting that determines what Claude does without asking:

```bash
claude remote-control --permission-mode acceptEdits
```

On her phone she taps **+** in the prompt box. The **Permission** row isn't showing, so she taps **More** and finds it there. At a browser on claude.ai/code she would have clicked **+** and chosen **Permission mode**, or used the prompt box's mode dropdown if that option was absent.

The app shows Accept edits, matching the flag. Because she started this session herself, her options are Manual, Accept edits, Plan, and Auto. Auto is usable only if the session meets the auto mode availability requirements, and Bypass permissions can't be chosen from the app at all.

Back at her desk, she switches to Manual in the terminal, and the app updates to match. The display follows changes made in either place, with Bypass permissions as the one mode it doesn't show. Had the desktop app or the VS Code extension hosted the session, mode changes would have been reported to claude.ai as they happened in the same way.